**Can I make the cache entries for Claude's server tool results last an hour, like the rest of my cached prompt?**

Not the ones the API creates by itself. When a Claude API request contains at least one `cache_control` marker and Claude calls a server tool (web search, web fetch or code execution, for example), the API sets its own cache breakpoint on that tool's result before it runs the next iteration of the agentic loop. This automatic breakpoint always uses the default TTL (time to live) of 5 minutes. The TTL on your markers doesn't carry over to it, so a request in which all your markers use a 1-hour TTL still gets a 5-minute breakpoint on the server tool result.